**`get_policy(claim_id)` versus `get_all_policies()` in Claude tool design**

These two signatures illustrate a cost rule for tools given to Claude through the Claude API:

```
get_policy(claim_id)    # narrow accessor: preferred
get_all_policies()      # broad data dump
```

The narrow accessor returns only what was asked for, whereas the data dump sends everything into the context as input tokens. Tools that return lists follow the same rule by accepting `limit`, `fields` and `date_range` parameters, which let a call narrow its result.